**`httpx2.Timeout(10, connect=2)` in the refresh sample**

This timeout, in the Python version of Anthropic's full Linked billing refresh sample (Claude Platform OAuth, beta), gives a request 2 seconds to reach `auth.claude.com` and 10 seconds to get an answer.

```python
REQUEST_TIMEOUT = httpx2.Timeout(10, connect=2)
SECOND_REQUEST_DEADLINE_SECONDS = 4  # keep this under the 10-second read timeout
```

A second request goes out only within 4 seconds of the first. That leaves it time to arrive inside the 30-second window for repeating a replaced refresh token. Because 4 falls inside the 10-second wait, a request that timed out is never resent.